**What a `compaction` block does to earlier system messages**

The `compaction` block from Claude's on-demand compaction (beta) replaces the messages it summarizes, and `role: "system"` messages in that range are summarized along with the rest. Two things lapse as a result. Their text instructions stop applying, and a per-message effort level that they set is not carried over. Until a later message sets a level, turns use the request's top-level `output_config.effort`. If the request doesn't set that field, the model's default effort applies.